**Will it still work after the move to another API?**

A developer has a working prototype of a crossword-hint app on the Messages API, with several Claude Platform features switched on. The plan is to rebuild it on a different Claude Platform API, and the working assumption is that everything carries over unchanged.

Check that assumption one feature at a time. Platform features such as prompt caching, citations and the effort setting are features of Claude Platform that work across its APIs, but each feature's own page says where that feature can be used. So the developer lists the features the app relies on and reads the availability on each page before porting.

Two other properties are also given per feature: eligibility under zero data retention (ZDR) and HIPAA readiness. Both appear on the "API and data retention" page.